Input trimming and tool search both reduce the tokens that a Claude API request carries. In Anthropic's tests, input trimming removed a further 21% to 26% from a small triage agent's bill. Tool search saved 45% when 500 tool definitions were attached, and 20% when a GitHub MCP server's toolset was deferred. It costs no quality for tools that the task never needs. Both levers are neutral on latency.